In a school-timetable generator built on Claude Managed Agents (beta), one Java line created the always-allow policy object by handing an enum value to a shortcut method. Under Java SDK v3 and Claude API version `2026-10-21`, the compiler cannot find that shortcut.

`BetaManagedAgentsAlwaysAllowPolicy` had one required field, a `type` with a single possible value. Version 3 has the builder fill such fields in, which leaves this class with no required fields at all. A class in that position loses `of(type)`, and the unions that contain it lose the overload that accepted the enum, such as `ofAlwaysAllow(type)`.

The object is now created from a builder with nothing set on it:

```java
BetaManagedAgentsAlwaysAllowPolicy policy =
    BetaManagedAgentsAlwaysAllowPolicy.builder().build();
```

Any other class emptied of required fields by this change is constructed with the same empty-builder pattern.